**Accounting for every request, not only the good ones**

Of 8,000 workout plans that a fitness app asked Claude to draft in bulk, a few dozen never showed up, and the log says nothing about them. The Java code handles successes only.

In the Java SDK for the Message Batches API, which processes Messages API requests asynchronously, each `MessageBatchIndividualResponse` has a `customId()` identifying the request and a `result()` with four possible outcomes: `succeeded()`, `errored()`, `canceled()` and `expired()`. Each is checked with `ifPresent`.

```java
try (StreamResponse<MessageBatchIndividualResponse> results =
        client.messages().batches().resultsStreaming(batch.id())) {
    results.stream().forEach(response -> {
        String id = response.customId();
        response.result().succeeded().ifPresent(ok -> System.out.println(id + ": ok"));
        response.result().errored().ifPresent(failed ->
            System.out.println(id + ": " + failed.error().error()));
        response.result().canceled().ifPresent(canceled -> System.out.println(id + ": canceled"));
        response.result().expired().ifPresent(expired -> System.out.println(id + ": expired - resubmit"));
    });
}
```

An expired request needs to be resubmitted, so the app should gather those IDs for another batch.